**Running a beta deployment from Go and getting the run back**

To run a deployment, a client posts to /v1/deployments/{deployment_id}/run. The response is a deployment run and not the deployment itself, so Go code should expect the type `*anthropic.BetaManagedAgentsDeploymentRun`. The caller supplies the deployment's ID followed by an `anthropic.BetaDeploymentRunParams` struct. Within the Anthropic Go SDK (anthropic-sdk-go), the beta method that does this is `client.Beta.Deployments.Run`.

```go
client.Beta.Deployments.Run(ctx context.Context, deploymentID string, body anthropic.BetaDeploymentRunParams) (*anthropic.BetaManagedAgentsDeploymentRun, error)
```